The owner of a landscaping business has an offer with a non-compete clause, no attorney, and little idea what to ask one. When a user configured as Non-lawyer says no attorney has reviewed the offer, the hiring-review skill of Anthropic's employment-legal plugin (repository anthropics/claude-for-legal) provides a brief to bring to one.

The brief covers the candidate, role and jurisdiction, the exempt or non-exempt classification call and why, the restrictive covenants and their enforceability, applicable jurisdiction-specific requirements, and open questions. It lists what could go wrong: misclassification liability, an unenforceable non-compete, a missing required notice, or conflicting at-will language. It suggests questions too, such as "can we use our standard non-compete here".

For finding a lawyer, the skill points to a professional regulator's referral service, such as the state bar in the US or the SRA/Bar Standards Board in England & Wales.